A documentation fix that should arrive as a reviewable pull request needs two things configured in Claude Managed Agents (beta). The agent must have the files and git, and it must have a tool that opens the PR. Mounting the repo covers only the first need, since that mount is limited to filesystem and git access. The PR tool comes from GitHub's MCP server and is called `create_pull_request`. The mount itself is the `github_repository` session resource, and it is insufficient for PRs without that MCP access.